A user types, "Move my meeting to Friday," and something has to pick the rescheduling function over the cancellation function. In an application built on the Claude API, Claude makes that choice, and chooses the moment, from what the conversation contains. The engineer's side stays close to classical API work: a schema is defined for each function, the callback is handled when a call comes in, and a result is returned. This typed interface with a language model as the caller is Claude tool use.